An answer from Claude Opus 5.5 arrives normally, yet it wasn't built on reasoning that another account generated earlier in the conversation. One possible cause is that the other account has lost its good standing, which lets the Claude API discard its thinking block without failing the request. The same can happen with Claude Opus 5 and 5.6, Claude Sonnet 5.5 and 5.6, Claude Haiku 5.5, and Fable and Mythos models. This is the rule on blocks from an account that isn't in good standing.